Fresh from installing the stack for a tutoring app, a developer wants to send test requests from a laptop before any ingress exists. An old mock server may still be listening locally on the same port.

For self-hosted Claude Managed Agents on Kubernetes, forward the server's port in a terminal of its own:

```bash
kubectl -n cma-server port-forward --address 127.0.0.1 svc/cma-server 8400:8400
```

The `--address 127.0.0.1` flag makes the command fail if another program already holds the port. Treat that failure as a stop: free the port and run the command again before continuing, since whatever is listening there could read the keys you send. Once forwarding is up, reach the server at `127.0.0.1`, not `localhost`.

The Service name `cma-server` is that of a new install. A server values file with `earlierNames: true` uses different names.